`source_information`, in the Claude Cookbook tutorial "How to build a RAG system using Claude and MongoDB" (March 6, 2024), is a string describing every article that the MongoDB vector search retrieved. Each entry occupies one line and lists six labeled fields: Title, Company Name, Company URL, Date Published, Article URL and Description. The Python function `handle_user_query` builds the string in this loop, ending each entry with a newline:

```python
for result in get_knowledge:
    search_result += (
        f"Title: {result.get('title', 'N/A')}, "
        f"Company Name: {result.get('companyName', 'N/A')}, "
        f"Company URL: {result.get('companyUrl', 'N/A')}, "
        f"Date Published: {result.get('published_at', 'N/A')}, "
        f"Article URL: {result.get('url', 'N/A')}, "
        f"Description: {result.get('description', 'N/A')}, \n"
    )
```